`/cwc-fix` is the Claude Code command for repairing a broken setup in Anthropic's Agent Battle workshop, and the blunter alternative is the command below. The error "Cannot GET /view" means a stale bot from an earlier clone is holding port 8088, which `./setup.sh --restart` or `/cwc-fix` resolves. The message "bot is not connected to the relay" means the bot lost its connection to the event server. It reconnects automatically within seconds, so `./setup.sh --restart` is needed only if the message persists.

```bash
./setup.sh --restart && rm -f .agent_cache.json
```